**We don't use thinking, so I can skip that part of the Claude Haiku 5.5 migration, right?**

*Nothing in our repo mentions a `thinking` parameter. I figured those changes were for other teams.*

They apply to you too. On Claude Haiku 5.5, a Messages API request that has no `thinking` field runs with adaptive thinking. It stays on unless the request turns it off explicitly:

```json
"thinking": { "type": "disabled" }
```

If you keep omitting the field, a response can open with one or more thinking blocks ahead of the answer. Any code that treats the first content block as the reply needs to change so that it chooses blocks by their `type` field and ignores position. Check your `max_tokens` values as well, since thinking counts toward that limit.